A memory version in Claude Managed Agents is the immutable record created each time a memory changes. A memory is a path-addressed text document in a memory store, the beta feature that carries information across sessions. Because every change produces a version, developers get an audit trail of everything the agent writes, along with point-in-time recovery.